A platform engineer named Tomás pushes a new value for one organization-wide setting in the middle of the afternoon. He wants confirmation that running Claude Code sessions picked it up, but his team never turned on logging of the settings themselves, so he assumes telemetry can't show it.

It can. Claude Code v2.1.274 or later sends the OpenTelemetry event `claude_code.managed_settings_resolved` with `managed_settings.trigger` set to `"change"` when managed settings or the policy helper's state change during a session. A changed setting value counts as a difference even when `OTEL_LOG_MANAGED_SETTINGS`, the opt-in variable that adds a redacted copy of the settings, is off. Tomás queries for `change` events after his push.

Claude Code sends a `change` event only when an attribute differs from the last event it sent, so a session where nothing differs stays quiet.